The team behind a hotel front-desk chatbot written in C# upgraded the `Anthropic` package to 13.0.0, and every line that builds a guest's message with `Role.User` now refers to something that no longer exists.

Version 13 of the Claude API's C# SDK, the first to use API version `2026-10-21`, removes the `Role` enums from both `Anthropic.Models.Messages` and `Anthropic.Models.Beta.Messages`. In v12, `MessageParam` and its beta counterpart `BetaMessageParam` were classes with a settable role. Each is now a union of three classes, one apiece for user, assistant and system messages. The class itself states the role, so the fix is to name it and drop `Role`:

```csharp
// Before
Messages = [new() { Role = Role.User, Content = "Hello, Claude" }],

// After
Messages = [new UserMessageParam { Content = "Hello, Claude" }],
```

No cast is needed, since each role class converts implicitly to the union. The shorter `new UserMessageParam("Hello, Claude")` is equally valid.